A self-stored connect token, meaning one that you put into Kubernetes yourself with no secrets tool, is replaced in five steps on a Helm install of a Claude Enterprise MCP tunnel:

1. Record the old Secret's name from `tunnel.connectTokenSecret`.
2. Create a new Secret that holds the new token.
3. Set `tunnel.connectTokenSecret` to the new name and apply the change.
4. Verify which Secret the pods read, and continue only if the new name alone appears.
5. Delete the old Secret, but keep the `mcp-tunnel` Secret.

If the install has another name, use it in place of `mcp-tunnel`.